A key scoped to `read:org_audit` can call every `GET` endpoint in the user management part of the Claude Admin API for a Claude Enterprise (claude.ai) organization. That covers reading members, invites, groups, group members and custom roles. The scope belongs to Enterprise Admin API keys and is read-only, so `POST` and `DELETE` requests still need `write:members` for members and invites, or `write:rbac_groups` for groups.